# How MCP Requests Carry Their Protocol Version

The Model Context Protocol (MCP) specification sorts its revisions into two eras according to how a client and a server agree on what they are speaking. **Legacy** versions, meaning `2025-11-25` and earlier, establish a session with an `initialize` handshake. **Modern** versions, meaning revision `2026-07-28` and later, convey version, identity and capabilities as metadata attached to each request. An implementation that supports versions from both eras is called **dual-era**.

Revision `2026-07-28` has no negotiation handshake at all. Each request states the protocol version it uses, and the server decides whether to accept or reject that request independently of any other. Version agreement is therefore a matter of what appears on the request in hand rather than something settled once at the start of a session.

The declaration lives in the request's `_meta` field, and every request includes it. When the transport is HTTP, the version travels in a second place as well: the `MCP-Protocol-Version` header. The header is an addition to the `_meta` declaration, so an HTTP request carries the version in both locations.

These two styles can coexist in one server. Legacy clients expect an `initialize` handshake, and modern clients use per-request metadata. A server that wishes to serve both groups MAY implement both behaviors, which makes it dual-era. The specification words this as permission rather than obligation, so a server is also free to support modern versions only.